**Do I need to create an admin service account before running the Connect workload wizard?**

*Setting up a workflow that will manage Claude's Workload Identity Federation config, and I'm unsure of the order.*

No, the wizard handles it. In the Claude Console, open the Workload identity page at `platform.claude.com/keys/workload-identity` and select **Connect workload**. Create one federation rule for your automation, and under **Advanced rule options** set its OAuth scope to `org:admin`. The wizard then creates the new service account with the Admin organization role, or asks you to pick an existing admin service account as the target.

Match the rule to one exact workload identity and avoid broad patterns. For GitHub Actions, that means a subject pinned to a protected branch, like `repo:my-org/my-repo:ref:refs/heads/main`.